**Organization links and acceptance of the ZDR terms**

Organization links determine how far one acceptance of the **Platform Zero Data Retention terms** reaches on Claude Platform. When organizations are linked, accepting in one can switch on zero data retention (ZDR) in the others too. When they aren't linked, each organization needs an acceptance of its own. A company that offers ZDR to its customers from more than one organization therefore separates eligible traffic from other traffic in all of them before accepting anywhere.